**Q: How does the Litigation Legal plugin for Claude learn about my practice when I first set it up?**

Through a component named `cold-start-interview`, which the Claude marketplace listing calls the "house cold-start for the litigation plugin." The interview branches along two lines. The first is role, where the choices are in-house, firm associate and solo. The second is side, where the choices are plaintiff, defense and both. A solo lawyer on the plaintiff side and a firm associate doing defense work would therefore follow different branches. The interview captures three things about the practice: risk calibration, landscape and house style. House style also figures in the Litigation Legal plugin's `brief-section-drafter`, which drafts brief sections in house style.